**Q: When matching a photo against labeled reference images with Claude, how should I order everything and attach the labels?**

Put it all in one `user` message of the Claude Messages API: reference images first, the target image last, then a text block that names the references in order and asks about the last image. The Claude Cookbook's vision notebook (published May 8, 2024, Python SDK, model `claude-opus-5-5`) used this arrangement with three labeled pant images. Claude matched the final photo to the Italian Melton Officer pants, which was the second reference.

```python
import base64
from anthropic import Anthropic

client = Anthropic()

def image_block(image_path):
    with open(image_path, "rb") as image_file:
        data = base64.b64encode(image_file.read()).decode("utf-8")
    return {"type": "image", "source": {"type": "base64", "media_type": "image/png", "data": data}}

message_list = [
    {
        "role": "user",
        "content": [
            image_block("wrinkle.png"),
            image_block("officer.png"),
            image_block("chinos.png"),
            image_block("officer_example.png"),
            {
                "type": "text",
                "text": "These pants are (in order) WRINKLE-RESISTANT DRESS PANT, ITALIAN MELTON OFFICER PANT, SLIM RAPID MOVEMENT CHINO. What pant is shown in the last image?",
            },
        ],
    }
]
response = client.messages.create(model="claude-opus-5-5", max_tokens=2048, messages=message_list)
```